Primer questions dominated the first rounds of tuning a paint store's Claude-powered advice chat, and drying times dominated the next few. One wrong answer about chalk paint and two about spray tips have sat on the failure list since day one, never selected for a fix.

The cause is built into eval hill-climbing. Each round, an analyzer names the single behavior that most often costs the grade. That is worst-bucket-first, so a long tail of small failure buckets costing one or two cases each never gets a turn.

Root-cause categorization exposes the tail. After two or three consecutive rounds in which the test score has not cleared the noise band, the developer spends a round having a fresh analyzer subagent bucket every remaining train-split failure as artifact gap, grader disagreement, harness/infra, structural or variance. Reading all the failures this way shows the many small gaps together.